**Why the orchestrator trusts creator claims without a signature check**

The environment secret authenticates the connection between Anthropic and the orchestrator of a Claude Code self-hosted environment, and that authenticated channel is the basis for trusting the creator identity given to the `spawn-runner` hook. The orchestrator performs no signature verification of its own on the token carrying those claims. That token, signed and good for a single use to authorize one runner spawn, is called the work order. Self-hosted environments are in public beta on Team and Enterprise plans.